**Q: I tried adding `allowManagedModsOnly` as a top-level key in our Claude Code managed settings to stop people installing mods. Is that the right place?**

Two corrections. `allowManagedModsOnly` is an option on a built-in plugin, so you set it under `pluginConfigs` in managed settings rather than as a top-level key.

It also governs running, not installing. The option stops every installed mod that doesn't count as your organization's from running its hooks, but a plugin that contains a mod can still install. To prevent the install, use the marketplace policy keys, such as the `strictKnownMarketplaces` allowlist and the `blockedMarketplaces` blocklist, which decide which marketplace sources plugins may come from.